**Got a 400 from `sessions.create()` after locking down my environment's network. Claude Managed Agents, with an MCP server. Cause?**

Check whether the environment's `limited` networking blocks the host of one of the agent's MCP servers. In Claude Managed Agents, `sessions.create()` detects that conflict and returns a 400.

The check is narrow, so a successful call afterward doesn't prove that everything connects. Two problems get past session creation: a wrong credential, and a blocked host that the agent reaches only from the sandbox at run time, such as a service that it calls from `bash`. Both appear only on first use, once the agent actually tries the credential or the host.